**`OTEL_LOG_TOOL_DETAILS=1` and cost attribution names**

`OTEL_LOG_TOOL_DETAILS=1` makes five attributes on Claude Code's OpenTelemetry cost counter, `claude_code.cost.usage`, carry real names: `agent.name`, `skill.name`, `plugin.name`, `mcp_server.name`, and `mcp_tool.name`. Without it, these attributes can replace a name with a `"custom"` or `"third-party"` placeholder. From v2.1.348, third-party plugin and skill names can appear verbatim even when the variable is unset.

```bash
export OTEL_LOG_TOOL_DETAILS=1
```